A language-tutoring app has been told to cut its Claude API bill, and the lead developer has a whiteboard of a dozen ideas in no order. Some would be invisible to students, and some might make the tutor worse. The team argues about each one separately.

Sorting the list settles most of the argument, because cost levers on the Claude API come in two kinds. Free wins lower what you pay without lowering output quality; prompt caching and batch processing belong here. Tradeoffs exchange cost for intelligence; effort and model choice belong here, and each changes what the model can do.

For every idea on the whiteboard, the developer asks one question: does it reduce the bill while leaving tutoring quality intact, or does it buy savings with capability? Ideas of the first kind go first, and ideas of the second kind go last.